The MicroPython code that ends up on a Cardputer-Adv's `/flash/` comes from a copy on the user's computer, and the `m5-onboard` skill in Anthropic's cwc-makers plugin is what installs it. For later iteration, the plugin's `cardputer-buddy` skill tells Claude to work within the local `build-with-claude` clone. The payload in that clone is the directory named `buddy/`.